**Once self-hosted Claude Managed Agents is up, Anthropic pushes updates to it automatically, correct? I'm estimating the ops load.**

That assumption is wrong: you install each release yourself. Self-hosted Managed Agents puts the service on your own infrastructure, and the operating work comes along with it. Three things are yours both to run and to secure:

- the server, `cma-server`, which serves the API and runs the agent loop
- the server's database
- your sandboxes, the isolated workspaces where an agent's tools run commands and work on files

Budget for upgrades as a task that recurs with every release. If your only requirement is that tools run on your infrastructure, self-hosted sandboxes are the alternative, since Anthropic runs the service under that option.